**Is the IAM prefix for Claude Platform on AWS just `anthropic:`? And is the signing name something different?**

The prefix is `aws-external-anthropic`, and the same string does both jobs. It is the SigV4 service name used when signing requests to Claude Platform on AWS, and it is the namespace for IAM actions. Actions follow the pattern `aws-external-anthropic:<Action>`, for example `aws-external-anthropic:CreateInference`.

You use these actions in standard IAM policy syntax to grant or deny specific API operations on specific workspaces:

```json
{
  "Effect": "Allow",
  "Action": "aws-external-anthropic:CreateInference",
  "Resource": "arn:aws:aws-external-anthropic:*:*:workspace/*"
}
```

This statement alone isn't a working policy. Every caller also needs `sts:GetWebIdentityToken` and `sts:TagGetWebIdentityToken`, which live outside that namespace.